# Agents, Deployments and Sessions in the Compliance API Activity Feed

The Compliance API endpoint `GET /v1/compliance/activities` returns a paginated list of activities for the authenticated tenant, which is the caller's parent organization or, for an organization with no parent, the organization itself. The optional `activity_types[]` query parameter narrows that list by type. Three families of types describe agent work on the API platform.

**Agents.** Four values cover the agent itself: `platform_agent_created`, `platform_agent_updated`, `platform_agent_archived` and `platform_agent_deleted`.

**Agent deployments.** A deployment has the same four stages, named `platform_agent_deployment_created`, `platform_agent_deployment_updated`, `platform_agent_deployment_archived` and `platform_agent_deployment_deleted`. Three more values describe its operation. Pausing appears as `platform_agent_deployment_paused`, and resuming appears as `platform_agent_deployment_unpaused`. When a deployment is run on demand, the feed shows `platform_agent_deployment_run_triggered`.

**Agent sessions.** Sessions follow the pattern again with `platform_agent_session_created`, `platform_agent_session_updated`, `platform_agent_session_archived` and `platform_agent_session_deleted`. Resources attached to a session have their own values: `platform_agent_session_resource_added` when one is attached, `platform_agent_session_resource_updated` when it changes and `platform_agent_session_resource_deleted` when it is removed. Archiving a thread within a session is recorded as `platform_agent_session_thread_archived`.

Because each family has separate names, a request for every creation across the three lists three values:

```http
GET /v1/compliance/activities?activity_types[]=platform_agent_created&activity_types[]=platform_agent_deployment_created&activity_types[]=platform_agent_session_created
```

The `activity_types[]` filter cannot be combined with `exclude_activity_types[]` in the same request.